Eight task components and a separate group of four cover the work of modelling a plant's data in one Claude marketplace plugin. The four are architect, builder, domain-analyst and reviewer. The eight handle connecting (connect), building (build-domain, build-library), populating (map-instances), binding to historian tags (bind-historian-tags), calculating (calculate-properties), explaining (explain-model) and querying (query-atlas). The plugin that lists all twelve is Timebase Atlas.